Tech Innovation is one of the themes defined in the theme-factory skill, which lives in Anthropic's anthropics/skills repository on GitHub. Its definition is the file `skills/theme-factory/themes/tech-innovation.md`. That file describes it as "A bold and modern theme with high-contrast colors perfect for cutting-edge technology presentations." A skill, in this repository's sense, is a folder of instructions, scripts and resources that Claude loads dynamically to improve performance on specialized tasks.